The endpoint object returned by Claude API organization webhooks (beta) has no field showing which key protects a value. When the default workspace uses a customer-managed encryption key, an endpoint's `name`, `description`, and signing secret may each be under your key or still under Anthropic's, depending on which requests were made after your key took effect. Getting or listing endpoints won't reveal the answer.